Interactive Storyteller and Hands-Free Coding Assistant appear among the project ideas of the ElevenLabs <> Claude cookbook in anthropics/claude-cookbooks. The first is a choose-your-own-adventure game in which Claude narrates the story and responds to the player's spoken choices, with different voice characters for each role. The second lets a developer describe code changes, bugs or features aloud while keeping hands on the keyboard. The cookbook calls it "Perfect for rubber duck debugging or pair programming solo."